`expires_at` comes with each key that `client.organization.api_keys.list` returns in the Python SDK for the Claude Admin API. It states when the key expires, and it is `null` for a key that has no expiration. Leaving `workspace_id` out of the call keeps organization-scoped keys in the results, so the listing covers every Developer API key that the calling credential can list.

```python
client = anthropic.Anthropic()

api_keys = client.organization.api_keys.list(limit=10)

for api_key in api_keys:
    print(f"{api_key.name}: {api_key.expires_at}")
```